Sealed Safety Data on Claude Platform has a retention period of up to 28 days. The data is part of Enterprise Frontier Safeguards (EFS), which is in beta, and it holds prompts, responses, and model reasoning encrypted in Anthropic's format. EFS requires customer-owned storage for it, meaning a bucket in the customer's own cloud account. The retention period is how long the data stays in that bucket, counted from when the request is sent.